A company runs a document-review service on Claude and resells it to law firms and insurers. Several of those customers have asked whether the safeguards offering that Anthropic makes for enterprises can reach them through this vendor.

On Claude Platform, that offering is Enterprise Frontier Safeguards (EFS). As of December 17, 2026, approved companies can offer EFS to their own customers. Two conditions apply. The company doing the offering has to be approved, and each customer receiving EFS has to be eligible. The vendor therefore can't promise EFS to every account on its books.

Offering EFS to customers is in beta. Before answering the law firms, the vendor should confirm its own approval, confirm which customers are eligible, and check the platforms where offering EFS is available.